To buy time for expiring files, an engineer at a weather forecasting startup halts an agent for two minutes and turns it on again, hoping that the cleanup countdown on the cluster starts over.

On a Kubernetes deployment of self-hosted Claude Managed Agents, that countdown is the days of `dispatcher.retentionDays`. They restart from zero after a pause only if the dispatcher recorded the pause. Two conditions govern the recording: the dispatcher checks every 5 minutes, and it records a pause only while `dispatcher.retentionDays` is above `0`. A two-minute pause can fall between checks, and it also ends the sandboxes of the agent's sessions.

For resetting idle time on purpose, an administrator sends an update session request with no changes to each session that is idle or `paused`. On anything other than the latest release, the engineer should also check whether the setting can delete files during a pause.